**Claude Compliance API integrations**

Claude Compliance API integrations are connections that security and compliance platforms have built on top of the Claude Compliance API. They let an organization monitor Claude activity from within the tools its team already uses. Once an integration is connected, Claude activity flows into the same dashboards and workflows that the team relies on for every other application. The Claude Compliance API is available to Claude Enterprise plans and to Claude Platform customers.